**Could I detect multiagent sessions by flagging any session that emits `session.thread_status_running`?**

That check would flag all of them. In Claude Managed Agents (beta), `session.thread_status_running` means that a session thread began executing, and every session emits it for its primary thread, including a session with a single agent. The event's presence says nothing about whether other agents are involved.

Multiagent sessions add something on top: transitions of child threads are also cross-posted to the primary stream. As a result, a `session.thread_status_running` event seen on the primary stream of a multiagent session may concern the primary thread or one of the children.